**Context edits and their side effects on the Claude API**

A context edit, meaning any change to conversation content already sent, breaks the prompt cache from the edited point onward. This holds for every edit, including those made to save tokens. Client-side edits of earlier turns carry a second cost on models that run the preserved-thinking check: they also invalidate the thinking that came later in the conversation.